Nothing is written to a litigation practice profile until the user has seen the existing value, supplied a new one, heard what the edit will alter downstream and confirmed it. Edits are handled singly, so the user is not taken back through the full cold-start setup interview. Claude receives these instructions from `/litigation-legal:customize`, a skill of the litigation-legal plugin in Anthropic's claude-for-legal GitHub repository, where writing to the config is the final action after confirmation.